`bundle add anthropic` puts the Anthropic Ruby SDK, the gem named `anthropic`, into a project that will call the Claude API. In a new directory it follows `bundle init`. The script then loads the gem with `require "anthropic"` on its first line, and the quickstart file `quickstart.rb` is executed through `bundle exec`.

```bash
mkdir claude-quickstart && cd claude-quickstart
bundle init
bundle add anthropic
```

```ruby
require "anthropic"
```

```bash
bundle exec ruby quickstart.rb
```